**I'm new to design and would love a second opinion on my layouts. Am I right that the Canva plugin for Claude can critique a design as well as change it?**

You are. One of the six skills in the Canva plugin for Claude is design feedback. It gives structured feedback on a Canva design in two areas: visual hierarchy and accessibility. This is a separate skill from the plugin's brand check, which compares a design with your brand kit. After installing the plugin and connecting to the Canva MCP server, you can simply ask, for instance with the listing's sample prompt "Give me feedback on this design's visual hierarchy".